A consultancy is building the same warehouse-labeling agent for three clients, each wanting the tools to execute on its own machines. One client calls the Claude API directly, one buys through AWS, and one uses Google Cloud. The lead needs to estimate whether the effort is equal.

Self-hosted sandboxes for Claude Managed Agents are in beta on all three options: the Claude API, Claude Platform on AWS, and Claude Models on Google Cloud (Anthropic managed). The beta header value is `managed-agents-2026-04-01`.

The Google Cloud estimate needs an extra line: there you write your own worker, the process that claims work items, and it calls the Environments Work endpoints. Authentication differs as well. On the Claude API the worker uses `ANTHROPIC_ENVIRONMENT_KEY`, while on a cloud platform it authenticates with that platform's credentials instead.